PaidSync, a Claude marketplace plugin for working with the user's own ad accounts, includes eleven skills. One is a start-here guide. The other ten are search terms cleanup, Meta audit, creative fatigue, campaign check, tracking health, waste across channels, what needs attention, results recap, budget pacing and competitor ads. The skills come together with the PaidSync connector, which links Claude to the accounts.